Because a .docx file is essentially a ZIP archive of XML files and other resources, editing its XML means extracting the contents to a directory and later rebuilding the document. Turning a directory named `unpacked` into a finished Word file looks like this:

```bash
python ooxml/scripts/pack.py unpacked reviewed-document.docx
```

The general form is `python ooxml/scripts/pack.py <input_directory> <office_file>`, and the extraction that comes before it is `python ooxml/scripts/unpack.py <office_file> <output_directory>`. Both commands belong to the docx skill for Claude shown in Anthropic's November 19, 2025 article on creating Skills.